**I'm designing fallback paths. For customers linked under `org:billing_attribution`, is there a second credential I can bill with besides our service account?**

There isn't one. In Linked billing, a beta feature of Claude Platform OAuth where customers pay for Claude usage through their own Claude organization, a customer who approved nothing but the deprecated `org:billing_attribution` scope can be billed only as the operator service account. That account is the identity your back end authenticates as. Such a customer has no token of their own, and the `access_token` that the code exchange returned isn't a substitute, so don't use it as one. If you want these customers to have their own tokens, turn on `billing:attribution` and **Offline access**, make sure the app has a default workspace, and have them approve again.